The `/comps` command in Anthropic's anthropics/financial-services repository has a quality checklist to complete before delivery. One item requires consistent time periods across the companies in the comparable company analysis: all LTM (last twelve months) or all FY (fiscal year). Another requires that sanity checks pass, which the checklist spells out as margins being logical and multiples being reasonable.

```
- [ ] Consistent time periods (all LTM or all FY)
- [ ] Sanity checks pass (margins logical, multiples reasonable)
```